Deshawn administers his team's Anthropic API account. A colleague suspects that their search agent is being rate limited, but Deshawn sees token usage comfortably within limits and not one exception in the application logs. He is ready to rule the theory out.

Both observations are compatible with throttling. In the Claude Messages API, server tools such as `web_search`, `web_fetch` and `code_execution` have rate limits that are separate from model token limits. Exhausting them does not raise an API error. The call returns HTTP 200, and `too_many_requests` shows up as a tool-result error inside the response. Claude (`claude-sonnet-5-5` in the Claude Cookbook's agentic search harness) usually retries within the sandbox.

The place for Deshawn to look is therefore the content of the responses, not the exception log. If the errors are there, the options are lower concurrency or contacting Anthropic support for higher tool rate limits.